**`path` on memory update**

The `path` parameter of `client.beta.memory_stores.memories.update()` in the Python SDK renames or moves a memory inside a Claude Managed Agents memory store. Memory stores are in beta and give agents information that survives between sessions. The call finds the memory by ID and assigns it the path you supply. Here the memory `mem` in `store` moves to an archive path:

```python
client.beta.memory_stores.memories.update(
    mem.id,
    memory_store_id=store.id,
    path="/archive/2026_q1_formatting.md",
)
```